**No checkbox. Can I just type `secret:my-id` as the value?**

*The claude.ai custom connector form has no secret reference option for me. Typing the reference by hand should work the same, yes?*

No, don't do that. When the **Use secret references from your self-hosted agent proxy** checkbox is missing, text typed into the value field is saved as the secret itself. Your `secret:my-id` would be stored as a literal credential value instead of pointing to an entry in the self-hosted Agent Proxy's secrets file.

Do two things instead. Check that an Agent Proxy key exists, since the form needs a self-hosted environment with a key that isn't revoked or expired. Then ask someone with permission to manage your whole organization to save the credential.